The designer of a meal-kit company's planning tool drew a board with columns for "gather recipes" and "balance the menus", expecting helper cards to sit under the right heading. The developer can't fill it in from Claude Managed Agents (beta) data. A workflow run, the execution of a program the agent wrote to coordinate other agents, moves through phases and creates threads, but no event or field says which phase a thread works in.

Progress comes from the phase events instead. `workflow_run.created` lists the declared `phases`, and `workflow_run.phase_started` and `workflow_run.phase_ended` report entering and leaving one by `workflow_run_phase_id`. Pair an end with its start through `phase_started_id`. Phases run one at a time and in order, though the API doesn't guarantee it. A workable redesign is a phase tracker on top with an ungrouped list of threads below it.